`ROOT = Path.cwd().resolve()` sets the project root that a Python file-writing tool on the Claude API must stay inside. The `path` in a tool input is untrusted model output, and schema validation alone does not check where it leads. Before writing, the code joins the path to `ROOT`, resolves it, and uses `is_relative_to` to reject anything that escapes through `..`, an absolute path or a symlink.

```python
from pathlib import Path

ROOT = Path.cwd().resolve()

target = (ROOT / args["path"]).resolve()
if not target.is_relative_to(ROOT):
    ...  # reject; do not write
```